Priya maintains an editor extension that generates a Claude Code plugin folder to match whichever compiler the user has selected. She already lists it in her team's marketplace with a `command` plugin source, which is a shell command that prints the plugin directory's absolute path. What she hasn't settled is whether Claude Code should take its own snapshot of that folder or read it where it sits.

The `mode` field makes that choice. With `copy`, Claude Code copies the printed directory into its plugin cache. With `link`, it uses the directory in place. Leaving `mode` out gives `copy`, because that is the default. Claude Code refuses to install a link-mode plugin on Windows.

```json
{
  "name": "formatter",
  "source": {
    "source": "command",
    "command": "my-tool claude-plugin-path",
    "mode": "copy"
  }
}
```

To have the folder read in place, Priya changes the value to `"link"`.